**No off-the-shelf package knows how this creamery ages cheese**

A creamery's production app already produces spreadsheets with Anthropic's ready-made Excel package. The head cheesemaker now wants the same hands-off help with cave humidity schedules and rind-washing routines, which exist nowhere outside the company.

A custom Agent Skill fits, because custom Skills package domain expertise and organizational knowledge as instructions, metadata, and optional resources. There are three ways to supply one:

* Upload it through the Skills API.
* Create it in Claude Code.
* Add it in claude.ai settings.

Since the creamery's app calls the Claude API, its developer uploads the aging guide through the Skills API. Custom and pre-built Skills work the same way. Once the aging Skill is available in the environment, the app's model, `claude-opus-4-6`, uses it automatically when relevant to a request, just as it uses the pre-built Excel Skill.